The Claude Security plugin's CI guide describes two forms of a repository's OIDC subject, and it assumes GitHub's default subject template. The first form includes numeric IDs; the second applies to an older repository without immutable subject claims.

```text
repo:<owner>@<owner-id>/<repo>@<repo-id>
repo:<owner>/<repo>
```

Renaming or transferring the repository can change which form it has. Configuring the wrong form causes the sign-in to fail.